Before an end customer connects a Claude Platform user profile to their Anthropic organization, the Verification Portal lets them review the platform's name, the profile ID, their organization and the invitation's expiry. They accept with **Link profile** or pass with **Skip for now**. Accepting leads to a **Profile linked** confirmation, and they remain in the portal, where programs available to their organization can be viewed and applied for. The review card is titled **Link your partner profile**.